**What the Zoom Scribe guidance was checked against**

To check its Zoom Scribe guidance against Zoom's own material, one reference drew on a sample repository, documentation, an API inventory and blog context. The repository was zoom/scribe-quickstart, the documentation was the pages under `docs/ai-services/`, and the OpenAPI inventory for AI Services was `api-hub/ai-services/methods/endpoints.json`. Blog context came from `introducing-zoom-ai-services` and `voice-insights-modernize-customer-support-with-scribe`. The result is the file titled "Samples Validation", part of the Scribe skill in the partner-built Zoom plugin for Claude, found in anthropics/knowledge-work-plugins.